**Q: So I've opened the Zoom plugin's Windows example for grabbing screen share frames, and I'd like to know what to write first. Where does it start?**

Step 1 is to implement a renderer delegate, the class whose callbacks the Zoom Meeting SDK invokes. The example in the partner-built Zoom plugin (Anthropic's knowledge-work-plugins repository) names it `ZoomSDKShareRendererDelegate`. The class derives from `ZOOMSDK::IZoomSDKRendererDelegate` and overrides three methods: `onRawDataFrameReceived`, `onRawDataStatusChanged` and `onRendererBeDestroyed`. Trimmed to those overrides, the declaration is:

```cpp
class ZoomSDKShareRendererDelegate : public ZOOMSDK::IZoomSDKRendererDelegate {
public:
    virtual void onRawDataFrameReceived(ZOOMSDK::YUVRawDataI420* data) override;
    virtual void onRawDataStatusChanged(
        ZOOMSDK::RawDataStatus status
    ) override;
    virtual void onRendererBeDestroyed() override;
};
```

The full class also has a frame counter and methods that turn file output on and off.